**`canonicalModel` and `provider` in `modelUsage` (Claude Agent SDK for TypeScript)**

`canonicalModel` and `provider` are two fields that version 0.3.218 of the Claude Agent SDK for TypeScript added to each entry of `modelUsage`, the usage data carried in result messages. They were added so that downstream billing can look up the correct rate table for an entry's `costUSD` value. The 0.3.223 release notes later documented `modelUsage` as cumulative, covering all query-pipeline calls, and as the field meant for cost accounting.